A user who wants to begin using Anthropic's regulatory-legal plugin after only a few questions can pick quick start. That route collects four things: role, practice setting, integrations (together called Part 0) and watchlist scope. Every other field in the config is marked `[DEFAULT]`, so settings such as digest cadence, policy library structure and the materiality threshold use defaults. Someone who picked full setup goes through the entire interview instead. The branching is defined in the cold-start-interview skill of the anthropics/claude-for-legal repository.